**Decision guide: does the Tella plugin cover your video task?**

The Claude marketplace lists a plugin named Tella, which is for editing Tella videos with Claude. These questions compare a task with what the plugin's listing says it offers.

**Is the video a Tella video?** The plugin is meant for your Tella videos. It connects the Tella MCP (Model Context Protocol) server and adds a set of skills for video work alongside that connection.

**Are you still deciding what to make?** Planning videos is among the areas that the plugin's skills cover.

**Does the video need errors taken out, or cuts made?** The listing names both removing mistakes and auto cuts.

**Is it a particular kind of video?** Skills are included for Shorts, and also for launch and changelog videos.

**Do you want titles or callouts?** Both appear in the list of what the Tella plugin's skills handle.

**Is the task about arrangement or motion?** Layouts, transitions and camera moves are all named.

For example, someone making a changelog video in Tella who wants mistakes removed, a title, some callouts and transitions would find each of those tasks among the areas that the listing names. The plugin's page is at claude.com/marketplace/plugins/tella.